# Retrospective: one dashboard ticket that became two

## What was requested

An engineering director asked for a single dashboard about Claude with two panels. One would show what the company spends, and the other would show how much developers use Claude Code. The company has a Claude Console organization for building with the Claude API and a Claude Enterprise organization for Claude apps such as claude.ai.

## What went wrong in planning

The ticket listed one dependency, "the analytics API," and was estimated as one integration. The author had merged two similar names. Anthropic gives administrators two separate families of reporting APIs:

- The **Usage and Cost Analytics API** covers token usage and cost.
- The **Analytics APIs** cover either Claude Code use or how people use Claude in Claude Enterprise.

A second assumption ran the other way. The ticket proposed showing spend for the Claude Console organization only, on the belief that cost reporting from code stopped there.

## What was corrected

The Claude Code panel was assigned to the Analytics APIs, since those are what a program calls to report on Claude Code use. The spend panel was assigned to the Usage and Cost Analytics API and widened to both organizations, because that API reports for either kind.

The credential plan needed a smaller fix. Admin API keys and tokens, the credential for managing an organization from code, also apply to both kinds of organization. The details differ, though: only admins create Console Admin API keys, and an Enterprise Admin API key works through the APIs that its scopes cover.

## Follow-up

The ticket was split in two, and each half now spells out the full API name.